Eight skills make up what is included in one Claude marketplace plugin for Remote's HR and payroll tools. Payslips are covered by `remote-payroll-and-payslips`, reports by `remote-reporting`, and leave by `remote-time-off-workflow`. The API group consists of `remote-api-auth`, `remote-api-forms`, `remote-api-integration`, `remote-api-onboarding` and `remote-api-webhooks`. The plugin that bundles this set is Remote.com.